Spotify's deterministic migration scripts each grew to thousands of lines, Niklas Gustavsson said in his Office Hours conversation with Boris Cherny, because they had to take care of every edge case in the code. The Spotify Chief Architect and VP of Engineering explained that even switching out one method in an API gets complicated when it can be called in five different ways, a lambda being one of them. Cherny, the creator of Claude Code, added a further case: once an API is aliased to a variable, the script needs variable and state tracking.